A new office IT coordinator inherits a Slack workspace where Claude appears in several channels. People keep asking him who was put in charge of Claude's settings for the design channel and how Claude got into it. His predecessor left no notes.

Three activity types in the Compliance API feed (`GET /v1/compliance/activities`) help rebuild the history. `ccr_channel_manager_added` is recorded when an org owner or admin assigns an organization member to manage the Claude-in-Slack configuration of one Slack channel. `ccr_channel_manager_removed` is recorded when an org owner or admin takes that assignment away. Each assignment concerns a single channel.

For the second question he checks `ccr_slack_channel_joined`, which records Claude's Slack app joining a public Slack channel at an organization administrator's request. He lists the three values in `activity_types[]`, a filter that cannot be combined with `exclude_activity_types[]`.